**I'm a clinical researcher and have barely touched an AI tool. I assume Claude Academy's AI Fluency for Scientists is really for bioinformaticians who already know this stuff?**

That assumption is mistaken on both counts. AI Fluency for Scientists, which is in beta on Claude Academy, is aimed at working scientists in the life sciences, and that audience covers bench, computational and clinical scientists alike. You also need no AI experience to take it. A clinical researcher who is new to AI is therefore inside the intended audience, as are a bench scientist and a computational one.